During a cloud cleanup, someone at a fitness app company altered a bucket that the company uses as customer-owned storage for Claude Platform. The on-call engineer learned of the problem late and now wants a page sent to her phone when that bucket goes bad, plus an all-clear afterward.

Organization webhooks, which are in beta, can drive both alerts. On November 23, 2026, they gained two event types:

- `external_storage.failed` is sent when a bucket used as customer-owned storage fails Anthropic's daily check.
- `external_storage.recovered` is sent when that bucket passes the check again.

Her webhook handler can open an incident on the first event and close it on the second. Both events come from a check that runs daily, so she should read them as the result of that check rather than as a live signal of the bucket's state.